Omar is building a chat bot in Rust that lets a budget owner say yes or no when someone asks for a higher Anthropic spending cap. He put both answers in one `match` expression, and the compiler complained that the arms have different types.

The Anthropic Rust SDK handles both decisions on the beta resource `client.beta().organization().spend_limits().increase_requests()`, but the two methods return different things.

`approve(IncreaseRequestApproveParams)` sends `POST /v1/organizations/spend_limit_increase_requests/{spend_limit_increase_request_id}/approve` and returns `IncreaseRequestApproveResponse`. `deny(IncreaseRequestDenyParams)` sends `POST /v1/organizations/spend_limit_increase_requests/{spend_limit_increase_request_id}/deny` and returns `BetaSpendLimitIncreaseRequest`.

```rust
// a: IncreaseRequestApproveParams, d: IncreaseRequestDenyParams
client.beta().organization().spend_limits().increase_requests().approve(a).await
client.beta().organization().spend_limits().increase_requests().deny(d).await
```

Omar can fix the error by handling each result inside its own arm.